**Setting up and tearing down a Zoom Video SDK client in a Vue 3 component**

Setup and cleanup of the Zoom Video SDK client follow the life of the component in the Vue 3 pattern from the Zoom plugin for Claude. When the component appears, it needs a created and initialized client, after which event listeners are attached:

```typescript
const zmClient = ZoomVideo.createClient();
await zmClient.init('en-US', 'Global', { patchJsMedia: true });
```

When the component goes away, leaving comes first and destroying the client second:

```typescript
await client.value.leave();
ZoomVideo.destroyClient();
```

Here `client` is the ref that holds `zmClient`. Vue's `onMounted` hook runs the setup, and `onUnmounted` runs the cleanup.